A reporting tool for a hotel group splits Claude events by business unit, and its import fails whenever a row arrives with no organization. The developer had marked that column as required. In the Compliance API Activity Feed, the organization-wide activity record at `GET /v1/compliance/activities`, the field `organization_id` is either a string or `null`.

Its value follows three cases. Ordinarily it names the organization where the activity occurred. It is `null` when the event is not tied to an organization, as with activities that belong to a member's account. On a copy of an activity, which the feed records for a linked organization for certain events such as sign-ins, it names the organization that the activity was copied to.

`organization_uuid` is scoped identically and expresses the organization as a UUID, so it is nullable too. The fix is to let both columns accept null.